**First running result: a checklist**

The first running result is the `tool_result` with `"status": "running"` that makes a custom tool call async on the Claude API. Its `content` should:

* be short
* state that the work is still running
* identify the work, for example by job ID, which Claude needs if another tool, such as a cancel tool, accepts one
* omit text from sources outside your control
* omit anything that reads like a final outcome, which can lead Claude, on models that support async tools, to treat the call as finished

```json
{ "type": "tool_result", "tool_use_id": "toolu_01", "content": "Started job 12. The tests are still running.", "status": "running" }
```